**Why does Claude Cowork work for Alice Fong's finance tasks at Anthropic? What does she feed it?**

Her explanation, in a May 2026 Anthropic article, is that Claude Cowork sees the same context she does, including documents, local files, email and Slack. Google Workspace and Slack connectors pull decisions and reasoning from docs, email and Slack on a continuous basis. Fong adds two habits of her own. A document that matters gets committed to project memory. And when a decision is made in a long cross-functional thread, she has Claude pull out the conclusion and the reasoning, so both are on hand the next time the topic surfaces in a board cycle.